After a bug garbled a batch of output, the maker of a museum audio-guide script generator promises to redo the work at its own expense. The museums normally pay for their Claude usage themselves, and the team wonders whether they must be disconnected for the reruns.

No disconnection is needed. Linked billing, a beta feature of Claude Platform OAuth on the Claude API, settles the payer on each request, so one customer's usage can be split. Regular jobs set `bill_to` to `user_profile` in the `billing_policy` body field, and the museum's Claude organization pays. Reruns set `bill_to` to `self` or omit `billing_policy`, and the developer pays. Sending `billing_policy` requires the beta header `user-profiles-billing-2026-10-01`.

One exception applies: if Anthropic has limited the developer's organization to billing customers, the developer can't pay for requests itself.